**Q: I thought it'd be neat to chain my MCP server tests: question one has the model create a record, then question two asks about that record. Does that fit Anthropic's evaluation guidance?**

No, that design breaks two core requirements of the MCP Server Evaluation Guide in Anthropic's mcp-builder skill. First, questions must be independent: none may depend on another question's answer, and none should assume that write operations were performed while processing a different question. Your second question assumes exactly such a write. Second, questions must need only non-destructive and idempotent tool use, so no question should instruct or require modifying state to reach the correct answer. Creating the record in question one modifies state.